Three older services at a cheese distributor are pinned to `claude-opus-4-7`, `claude-opus-4-5-20251101` and `claude-haiku-4-5-20251001`. A developer wants to add reasoning between inventory lookups and wonders whether those versions rule it out, since the example she found names a newer model.

That example is Anthropic's tutorial on thinking across tool calls for the Claude API. Its Python request sets these values:

```python
response = client.messages.create(
    model="claude-opus-5-6",
    max_tokens=16000,
    thinking={"type": "adaptive", "display": "summarized"},
    tools=[get_record],
    messages=messages,
)
```

The model in the code is only one of those supported. From the 4.x generation, the tutorial supports six: `claude-opus-4-8`, `claude-opus-4-7`, `claude-opus-4-6`, `claude-sonnet-4-6`, `claude-opus-4-5-20251101` and `claude-haiku-4-5-20251001`. All three pinned versions appear there. Two of the six IDs end in a date, which is part of the name as listed.